**I just started using Claude inside PowerPoint and it's saving me hours. Is there anything I shouldn't lean on it for?**

Claude for PowerPoint, the add-in for Pro, Max, Team, and Enterprise plans, is not recommended in three situations. The first is a final client deliverable that goes out with no human review, so a person should check the deck before it is sent. The second is a presentation holding highly sensitive or regulated data when proper controls are not in place. The third is using the add-in as a substitute for your own judgment on design and narrative flow. You can ask Claude to draft slides or restructure a storyline, but the decisions about how the deck looks and how the argument runs stay with you.